During a pricing review, a garden-center chain temporarily takes its plant-advice agent out of service. Right away, the kiosk software crashes while rendering a session's state, because it treats that value as text, and shoppers who type a question get a failure.

The kiosks talk to a self-hosted Claude Managed Agents server, where an agent can be paused. While it is paused, two things change:

- The `status` field of its open sessions (`Status` in the C# and Go SDKs) is an object instead of a string.
- New sessions, messages, and tool confirmations return a `400` error.

The client should check whether `status` is a string or an object before comparing or displaying it. It should also handle the `400` on those three operations, for example by telling shoppers that the adviser is unavailable for now.